**Message patterns in the Model Context Protocol (revision 2026-07-28)**

The Model Context Protocol (MCP) connects a client and a server that exchange JSON-RPC messages of three kinds: requests, responses, and notifications. A message pattern is a way of composing those messages into an interaction. Revision 2026-07-28 of the MCP specification defines three patterns for the core protocol: Request and Response, Multi Round-Trip Requests, and Subscribe and Notify.

All three start from the same side, because every interaction begins with the client. The client sends requests and notifications. The server answers each request with a response, which holds either a result or an error, and it has the option of sending notifications scoped to that request before the response.

The division of roles is strict. Servers MUST NOT initiate JSON-RPC requests, and clients do not send JSON-RPC responses. A request therefore always travels from client to server, and a response always travels from server to client. Notifications are the one message kind that both parties send.

These patterns are the foundation for the rest of the core protocol, since all core protocol features are built from them. Someone studying a core feature in this revision can expect its traffic to be made of these interactions. The set can grow over time: a protocol revision that adds a pattern defines it on the specification's message patterns overview page, alongside the existing ones.